The credit for unused time is an automatic adjustment that applies when a Claude Pro plan is switched from monthly to annual billing. It covers any time that remains on the current monthly subscription when the switch is made, and it is applied to the first annual invoice. The subscriber does not need to request the credit, because it is added as part of the change.